Whether a line of Anthropic SDK middleware acts on the outbound trip or the return trip depends on where it sits in the function. Lines ahead of the forwarding step execute as the request goes out; lines following it execute as the response comes back. The function then returns either the response it received or a substitute. That forwarding step is the call to the next handler, written `call_next(request)` in Python.

```python
def trace(request, call_next):
    print("outbound")
    response = call_next(request)
    print("inbound")
    return response
```